# Four turns, annotated: a Claude API thread moves to its fallback model

This walkthrough follows raw Messages API requests that use message threads (beta header `message-threads-2026-08-12`) together with server-side fallback on the Claude API. Only the `thread` field of each request is shown.

**Turn 1** sends the full conversation, `system`, `tools`, and `fallbacks`.

```json
"thread": {"type": "create"}
```

Including `fallbacks` here commits the thread: every later request must carry the parameter too. Its value may vary, but adding or dropping it on a continue request produces a 400 error with the code `thread_fingerprint_mismatch`.

The client reads `stop_reason` first. It is neither `"refusal"` nor `"schema_enforcement_failed"`, so the client searches `usage.iterations` for a `fallback_message` entry, which a streaming client would find in the final `message_delta` event. There is none, so the thread can go on.

**Turn 2** sends only the new message, plus `fallbacks`.

```json
"thread": {"type": "continue", "previous_message_id": "<previous id>"}
```

This time `usage.iterations` holds a `fallback_message` entry, meaning a fallback model was the author.

**Turn 3** is a create request again. It contains the whole conversation, the fallback model's response, and the user's next message, and it retains the `server-side-fallback-2026-07-01` beta header. The client chooses to settle on the fallback model: `model` takes the value named in the `fallback_message` entry, `fallbacks` is omitted, and the remaining parameters are ones that model accepts. Reusing turn 1's values unchecked is risky, since the fallback attempt might have run under different settings and the API might reject them. The API stores this thread right away.

**Turn 4** comes after the same checks pass on turn 3's response. With no `fallback_message` entry present, the client continues from the new `id`, still without `fallbacks`, on the fallback model.